**Same prompts, same effort string, newer Claude model, and our token usage moved. Did we break something in the migration?**

Not necessarily. On the Claude API, the value in `output_config.effort` names a level, and the token allocation behind that level can change from one model to the next. Default effort also differs by model. The level you tuned on the old model was measured on that model, so it isn't safe to carry over. Look up the new model's own default effort and run a fresh sweep from there: replay your sample requests at each level the model accepts and compare pass rate and mean cost. Choose the level from the new numbers.